Consider two files an agent wants to show Claude mid-conversation: one its user wrote for Claude to follow, and one that several other people can edit. Appending either leaves earlier reasoning intact on Claude API models with preserved thinking (Sonnet 5.5+, Opus 5.5+ and others), but they go in different places. The first may travel in a user message, since the user expects it to be obeyed. The second is text the user has no expectation of Claude trusting, and like stored memory it goes only in a `tool_result`.